**The directional label**

The directional label marks per-round scores in a hill-climbing report when the eval of a Claude-powered app was not split into train and test. With no held-out set, meaning no cases kept away from the analyzer that proposes changes, the headline serves as an iterate-on number and not as a publish number. The label does not make the scores worthless: an improvement that holds across reps, the repeated runs of each prompt, is real signal.